**Timeline: Claude at World Wide Technology**

This sequence follows Anthropic's case study of World Wide Technology (WWT), a technology solutions provider.

**2025.** WWT's Great Place to Work survey results put the share of employees using AI at 57%.

**February 2026.** WWT began using Claude, with engineers adopting it first. Claude Opus 4.5 had already changed what they expected from AI-assisted development, and they moved to agentic coding, in which Claude carries a task through many steps. In the first month, Claude had a couple hundred users at WWT.

**April 2026.** A workforce AI summit gave every employee Claude Cowork, Claude Code and Claude's premium models.

**After the workforce rollout.** Business teams prototyped tools in Claude. The engineers who had taken up agentic coding in February were also the ones who hardened those prototypes for use across the company, so a tool started by one team could reach everyone who needed it. In quoting, a pilot of Claude automations handled routine quotes. The case study reports that customers got those quotes back faster, with less room for human error, while the sales operations advisors who used to assemble them gave more time to complex configurations and to supporting sellers and customers.

**At the time of the case study.** Claude was reaching about 9,000 WWT employees a month, more than any other AI tool there, and those employees had built more than 200 custom skills. The most recent Great Place to Work survey put employee AI use at 80% for 2026, against an industry benchmark of 70%. Compared with before, more employees reported excitement about AI, trust that it is used fairly, and a finding that AI tools help them.